**If a developer already has an API key or a claude.ai login, does Claude Code forward that to our gateway too once company sign-in is on? I figured it would send whatever it has.**

It doesn't. When a Claude Code session uses company sign-in, configured through the managed `inferenceIdpOidc` setting, the LLM gateway receives the token from that sign-in and no other credential. The developer's personal API key stays out of it, as do their auth token, any output from `apiKeyHelper`, and their claude.ai login. This applies to sessions that actually use company sign-in, which requires Claude Code v2.1.347 or later.